Who decides how much a Claude model thinks depends on the mode. When the developer sets it manually through `budget_tokens`, as on earlier models, the mode is called extended thinking. When the model makes that decision itself, guided by the effort parameter, the mode is adaptive thinking. This second mode is always on for Claude Sonnet 5.6, Claude Opus 5.6, and Claude Fable 5.2, whereas Claude Haiku 5.5 is marked simply as adaptive.